**16 keys, 64 characters, 512 characters**

Sixteen keys is the most that a platform can use for free-form key-value pairs when updating a Claude API user profile, the record of an entity that the platform serves. Each key may run to 64 characters. Each value is a string and may run to 512 characters. The field bound by these numbers is `metadata`, an optional body parameter of Update User Profile, which is called as `POST /v1/user_profiles/{user_profile_id}`.